User IDs, and in some cases names and email addresses, can come back to a Compliance Access Key that lacks `read:compliance_user_data`. They arrive through Admin API reads of a Claude Enterprise organization's connectors and members' connector requests (in beta), and of its plugins and plugin marketplaces, which extend to the personal plugins of members and the files in them. The scope that allows these member-identifying reads is `read:compliance_org_data`.